# Incident write-up: a mistyped beta value on `claude-fable-5-2` requests

**Summary.** After a configuration change, a Python service's Claude API calls to Claude Fable 5.2 started failing with HTTP 400. The cause was a wrong date in a beta string.

**Background.** The service uses server-side refusal fallbacks, an opt-in beta feature. When `claude-fable-5-2` declines a request on policy grounds, the API re-runs that request on a fallback model within the same call. The `fallbacks` parameter turns this on, and a matching beta value must be sent with it.

**Cause.** An engineer retyped the beta value by hand and got the date wrong. The API recognizes exactly two values in this family, `server-side-fallback-2026-06-01` and `server-side-fallback-2026-07-01`, and answers any other `server-side-fallback-*` string with a 400.

**Which value to restore.** The two valid values cover different shapes of the parameter:

| Beta value | Array, such as `[{"model": "claude-opus-4-8"}]` | Scalar `fallbacks: "default"` |
|---|---|---|
| `server-side-fallback-2026-06-01` | Supported | Not supported |
| `server-side-fallback-2026-07-01` | Supported | Supported |

The team picked the July value, since it keeps working if the service later moves to the scalar form.

**Fix.**

```python
response = client.beta.messages.create(
    model="claude-fable-5-2",
    max_tokens=16000,
    betas=["server-side-fallback-2026-07-01"],
    fallbacks=[{"model": "claude-opus-4-8"}],
    messages=[{"role": "user", "content": user_text}],
)

if response.stop_reason == "refusal":
    handle_unanswered(response)  # the application's own handler
```

**Second finding.** The old code assumed that a request with fallbacks always produced an answer. A fallback model can decline as well, and `stop_reason: "refusal"` on the final response means that every model in the chain refused. The `if` branch above was added for that case.